Three kinds of per-user data in Zoom Phone are read with `GET` and changed with `PATCH`: policies, profile settings and the profile. Policies live at `/phone/users/{userId}/policies/{policyType}`, read by `GetUserPolicyDetails` and updated by `updateUserPolicy`. Profile settings live at `/phone/users/{userId}/settings`, read by `phoneUserSettings` and updated by `updateUserSettings`. For the profile itself, the Zoom plugin's Zoom Phone API inventory gives `/phone/users/{userId}`, with the operations `phoneUser` and `updateUserProfile`.